**Switching a service account between developer and admin in the Claude API**

To move a service account (a named non-human identity in your organization) to another org-level role, send `"developer"` or `"admin"` in the update body, and the new value replaces the old one. To keep the current role, either leave the field out or pass `null`, since both have the same effect. Choosing `"admin"` may demand a user OAuth token or a Console session. The field is `organization_role`, optional in the Claude API's beta Update Service Account endpoint.